**I've administered Claude Code for a while. If our org policy hasn't loaded yet, a session with no mode configured falls back to Manual mode, doesn't it?**

That was changed in Claude Code 2.1.326. Terminal and VS Code sessions with no mode set now start in auto mode, not Manual mode, when the organization's policy hasn't loaded.

Both conditions matter: the session has no mode set, and the policy has not loaded. The starting mode may not be final either. Under another 2.1.326 change, sessions that start in auto by default take a server-managed `defaultMode` once settings load, or Manual if settings fail with no stored copy and policy fails or requires it.